Leads of the Model Context Protocol (MCP) Governance Working Group hold autonomous authority over four kinds of decision: meeting logistics and scheduling, the working group's roadmap and review-queue submissions, the prioritisation of proposals inside the group, and editorial revisions to existing governance docs such as typos, clarifications and link fixes. The last of these carries a condition: an editorial revision must come with a documented rationale.